# Before and after: a fiction-writing app moves from Claude Sonnet 4.5 to Claude Sonnet 5.6

This example app drafts chapters through the Messages API. On Claude Sonnet 4.5 it set sampling parameters and used prefill, meaning that the last message had the assistant role and began the reply. Claude Sonnet 5.6 requires the conversation to end with a user message and returns a 400 error for a prefilled last assistant turn. Code from Claude Sonnet 4 and Claude Haiku 4.5 hits the same error.

| Goal | Before | On Claude Sonnet 5.6 |
|---|---|---|
| Skip "Here is your chapter" | Prefilled first sentence | System prompt asks for a direct answer |
| Outline as JSON | Prefilled `{` | Structured outputs, with schema keywords and response handling updated |
| Genre label | Prefilled `Genre:` | Structured outputs, or a tool with an enum field |
| Avoid an unwanted refusal on a villain's speech | Prefilled opening line | Clear instructions in the user message, which are usually enough |
| Recall the cast | Prefilled reminder | Reminder in the user turn |
| Finish a cut-off chapter | Partial chapter as prefill | Continuation request from the user |

The continuation request can read: "Your previous response was interrupted and ended with `[previous_response]`. Continue from where you left off."

The app's variety slider set `temperature`. That field, `top_p` and `top_k` each trigger a 400 error on Claude Sonnet 5.6 through their presence alone, so resetting the slider to the default value doesn't help. Only API versions earlier than `2026-10-21` tolerate default values, and they still reject `temperature` paired with `top_p`. The team removes all three fields, as code from Claude Sonnet 4.6, Sonnet 4 or Haiku 4.5 also should, and makes the slider choose style instructions for the prompt.